**Which edits to the advisor tool break existing thinking blocks, and on which models does that become an error?**

Three edits to the Claude API advisor tool (beta `advisor-tool-2026-03-01`, which lets the request's model consult a second model) do it: removing the tool, changing its `model`, and changing its `caching`. Each is an edit to `tools`, and it invalidates the thinking blocks already in the conversation history.

The request returns a 400 wherever the history-editing check is enforced. On Claude Opus 5.6, Claude Sonnet 5.6, Claude Fable 5.2 and Claude Mythos 5.2, that means every account. The exception is setting `thinking.block_binding.prefix_mismatch_behavior` to `"drop_block"`, which belongs to the beta `thinking-binding-controls-2026-08-01`. Setting it once is not enough: it has to be on the request that makes the edit and on every later request.